**Q: If a user picks an option in an `AskUserQuestion` dialog and also leaves a comment, where does the comment go? And will they see whatever is in `metadata`? I'm working in Python with the Agent SDK.**

Comments go in `annotations`, which holds the user's per-question annotations keyed by question text. Each value can carry `notes`, free-text notes on the selection, and `preview`, the preview content of the selected option. The field appears in both the tool's input and its output. The optional `metadata` input is separate: it carries analytics metadata such as `{"source": "remember"}` and is not displayed to the user.

```python
{
    "annotations": {
        "Which checks should run?": {"notes": "Skip the slow ones"}
    },
    "metadata": {"source": "remember"},
}
```